Get Session Thread is a beta endpoint of the Claude API for Managed Agents. It retrieves one thread of a session, and you call it with the HTTP method GET on a path that names both the session and the thread:

```
GET /v1/sessions/{session_id}/threads/{thread_id}
```

A thread here means an execution thread within a session. The endpoint returns that single thread as a `BetaManagedAgentsSessionThread` object. Example requests send the beta header `anthropic-beta: managed-agents-2026-04-01`.